Product manager Sofia wrote a prompt for summarizing meeting notes and has been trying it on one example at a time, keeping her inputs in a spreadsheet. She wants several scenarios lined up against the same prompt.

The Anthropic Evaluation tool supports multiple test cases. A reference answer in the evaluation set of the Claude Cookbook's retrieval augmented generation guide (published July 2, 2024) gives the mechanics: click the 'Add Test Case' button, then fill in values for the variables in the prompt. Variables are the parts of the prompt that take a different value in each case, such as Sofia's notes text.

The steps matter more than general planning advice. In that guide's recorded run, the judge model, Claude 3.5 Sonnet, rejected an answer that discussed organizing cases in spreadsheets or JSON files, because it left out the button and the variable values.